**Case study: three questions, three places to look**

An operations engineer supports an app on Claude Models on Google Cloud (Anthropic managed), the Claude API run by Anthropic and reached through a Google Cloud project. Nobody has changed the project's audit log settings. Cloud Audit Logs files this offering's entries under `claude.googleapis.com`, and only for requests passing through that service. One morning the engineer gets three questions.

**"Did the app submit its batch last night?"** Batches belong to Data Access logs, as do messages, files, skills, models and Claude Managed Agents resources such as credential vaults. Those logs are off by default, so last night's request wasn't recorded. To capture later ones, the engineer enables Data Access logs for `claude.googleapis.com` and selects every Data Access log type, because the routes are spread across different types.

**"Who changed a setting in the Claude Console?"** Admin Activity logs, which are always on, show that a colleague opened the Claude Console. They can miss what happened next. The record of Console changes comes from the Compliance API: the engineer turns it on and reads its Activity Feed.

**"Did anyone call an encryption key route?"** This one has an answer without any setup. Admin Activity logs cover the encryption key routes, along with some other organization-level routes that aren't listed on the IAM permissions page.

While reviewing the app, the engineer also inspects a response and finds a `request-id` header. Successful responses from this offering include it.